A consultancy is planning a long-running agent that reconciles shipping manifests, and it wants a model that tracks its own remaining space. The shortlist has two names, because only Claude Sonnet 4.5 and Claude Haiku 4.5 have context awareness, the automatic tracking of the remaining context window throughout a conversation.

Availability narrows that list. Claude Sonnet 4.5 is retired on Anthropic-operated platforms, and the Model deprecations page gives its retirement date and recommended replacement. Partner-operated platforms set their own retirement schedules, so a client deploying through a partner has to check that partner's schedule instead of assuming it matches Anthropic's.

A replacement outside these two models will not receive the context awareness tags from the API. In that case the consultancy can give the agent an explicit budget with task budgets, which are in beta, on a model that supports them.